"Claude Code" is the name of a workspace that appears in a Claude Platform organization without anyone creating it by hand. Anthropic adds it the first time a member signs in to Claude Code with a Claude Console account. Its job is to isolate Claude Code's API keys, usage and rate limits from the organization's other workloads. The first member is added to the workspace at sign-in, and every member who signs in later is added the same way.